Three things can end a response before its turn is finished: reaching `max_tokens`, the server timeout, or `pause_turn`. To receive the complete turn from a single call anyway, the Anthropic Ruby SDK can issue a follow-up request that picks up at the stopping point. The line below enables this and allows up to three resumes of one turn.

```ruby
client = Anthropic::Client.new(middleware: [Anthropic::BetaAutoResumeMiddleware.new(max_resumes: 3)])
```

The feature is in beta, and the class that provides it is `BetaAutoResumeMiddleware`.